**Q: Beginner question: what actually happens when a plugin is on a Claude Tag bundle's list? Where does it take effect?**

The Plugins that a Claude Tag Bundle holds load in the sessions that can use that Bundle. So the Bundle's list is how a Plugin reaches those sessions.

You set the list with Update Bundle Plugins, a beta organization endpoint of the Claude API: `POST /v1/organizations/claude_tag/bundles/{bundle_id}/plugins`. The `plugin_ids` array in the body replaces everything that the Bundle holds, and `null` or an empty array clears it. Each Plugin you add must be available to the organization, and Bundles that are managed in claude.ai return HTTP 400 when you try to update them this way.